**Which deploy problems warrant a page, and which can wait until morning, in the On-Call Kit's example?**

The escalation guidance in the example deploy-rollout triage reference of Anthropic's On-Call Kit (anthropics/oncall-kit) separates two cases. Deploys blocked fleet-wide, or a regression that is actively hurting users, are page-severity per `ONCALL.md`. When only one service's deploy is stuck and a workaround exists, the response is a business-hours ping to the service owner. Both conditions are part of that lighter case: a single service, and an available workaround. These thresholds come from the file's fictional example content, which shows what a reference looks like after a quarter of incidents and which the kit tells teams to replace with their own.